**So I've been poking around a Managed Agents agent with the Anthropic Terraform provider, and I keep running into permission policies. Do web search, the write tool and the toolset default each have their own set of choices?**

They share one set. In the `anthropic_beta_agent` data source, `permission_policy` is the permission policy for tool execution, and it appears at these paths, among others:

- `tools.agent_toolset_20260401.configs.web_search.permission_policy`
- `tools.agent_toolset_20260401.configs.write.permission_policy`
- `tools.agent_toolset_20260401.default_config.permission_policy`

Each of the three has the same read-only nested options: `always_allow`, `always_ask` and `auto`. The options are typed as nested Attributes and not as String values. In all three parent blocks, `permission_policy` sits beside a Boolean named `enabled`.